A technology lead at a regional bank has been asked to plan how the bank will bring AI agents into its work. She has budget for a small trial this year, and her board wants to know whether the same approach could later reach across the whole company.

Chapter 05 of Anthropic's financial services guide to building autonomous AI agents addresses this planning problem. Titled "Architecture patterns and agentic system design", the chapter says that financial institutions implementing Claude in Bedrock can choose from several proven architecture patterns. Each pattern is designed for different organizational needs and maturity levels, so she can pick the one that matches where her bank stands. The guide presents the patterns as blueprints for deployment that scale from simple proof-of-concept implementations to enterprise-wide AI ecosystems, a range that covers both her trial and the board's longer-term question.